So that a user's permission for Claude to load a skill is remembered, Anthropic saves the connector ID, skill name, and skill version when that user selects **Always allow**. Anthropic also caches what each connector offers: skill frontmatter like name and description, plus file paths, sizes, and hashes. These saved approvals and cached lists apply when a Claude Enterprise owner has enabled skills from connectors. Anthropic's key encrypts both, even though a customer-managed encryption key (CMEK) otherwise covers chat content along with skills and plugins.